Halfway through the month, Fatima, who handles advertising for a chain of bakeries, sees her Facebook and TikTok budget running down faster than planned. She wants recommendations, but she wants to decide on every change herself.

The `adspirer-social-ads-optimization` skill in the Adspirer Social Ads plugin for Claude addresses this. Working through Adspirer, it finds wasted Meta and TikTok spend and improves budget pacing, meaning how spend is spread over time. It is used for paid-social optimization recommendations and for user-approved changes.

That second use matches what Fatima wants: the plugin requires the user's approval for every spend change. She can ask Claude where money is being wasted and how to pace the rest of the month, then approve only the changes she agrees with.